A scheduled deployment in Claude Managed Agents (beta) runs an agent on a cron schedule, and it is archived automatically when that agent goes away. The timing depends on how the agent was removed. Archiving the agent archives the deployment in the same operation. Deleting the agent takes effect at the next scheduled trigger, which detects the missing agent and archives the deployment. Neither path records a deployment run.